Server tools shorten the list of retries in fallback credit recovery, the Claude Platform beta pattern (header `fallback-credit-2026-07-01`) for resending a refused request to another model with the refusal's credit token. If the refused response contains a `server_tool_use` or `mcp_tool_use` block, only the token-bearing retries are attempted, since a retry with no token would run those tools again. A 400 error on the last of them reaches the application, which can show the cost or ask first. In Python:

```python
types = {block.type for block in response.content}
if types.isdisjoint({"server_tool_use", "mcp_tool_use"}):
    attempts.append((messages, None))
```